For over a year, a bike-share operator's fleet-planning agent has run on Claude Opus 4.7, and the team now weighs an upgrade to Claude Opus 5.6 alongside a move to Microsoft Foundry. They need Claude to keep pacing long planning jobs against a token allowance. That capability is task budgets (beta), set through the Messages API field `output_config.task_budget` with the `task-budgets-2026-03-13` header. Both Claude Opus 5.6 and Claude Opus 4.7 support it on the Claude API, Claude Platform on AWS, Claude Models on Google Cloud (Anthropic managed and Google managed) and Microsoft Foundry (hosted on Anthropic). Neither is listed for Microsoft Foundry (hosted on Azure). The team can keep either model by choosing Anthropic hosting, or pick Claude Opus 5.5, Opus 5 or Opus 4.8 if it goes with Azure hosting.